**A local MCP server that acts for real instead of doing a dry run**

Suppose a local MCP server names a dry run as the default for an optional argument but never enforces that default itself. If Claude omits the argument, the server performs the real action, since Claude Desktop no longer fills the value in. The app used to supply such defaults, and they could end up clearing fields or archiving records. Applying defaults became each server's own job with the release of 2026-12-15, Claude Desktop v19.28495.1.